**The CopilotKit finance assistant: how the parts divide the work**

Claude Managed Agents are agents that Anthropic runs for a developer, with server-side sessions, sandboxed tools and an event stream that the developer's app consumes. The quickstart in `managed-agents/copilot-kit-ag-ui`, part of the anthropics/claude-quickstarts repository, applies them to a chat app in which the agent acts as a personal finance assistant. Anthropic hosts the agent loop and the container that the agent works in. CopilotKit renders the chat, and replies appear token by token.

Numbers are not limited to text. When the agent wants to show figures, it renders interactive charts inline in the conversation: payoff timelines, growth projections, budget breakdowns and scenario comparisons.

Two files define the agent, and the `ant apply` command turns them into two persistent resources. The first, `agents/financial-assistant.md`, describes the agent itself: the frontmatter at the top is the configuration, and the prose is the system prompt. The second, `environments/financial-assistant.yaml`, describes the container.

Conversation memory comes from sessions. Every chat thread corresponds to one managed session, which is why a follow-up question can build on earlier messages. For each session the server logs a Console trace URL, and opening it shows the raw agent activity alongside the chat. The server holds the map from threads to sessions in memory only, so a restart or a serverless cold start begins fresh sessions. The quickstart's README describes this arrangement as "Fine for a demo, not for production."